**Q: I run the Anthropic Terraform provider on Claude Platform on AWS. Terraform warns about my telemetry destination's workspace list and never notices when that list changes. What am I missing?**

A: Check whether Terraform has the `ListAccountTelemetryDestinationWorkspaces` action. On Claude Platform on AWS, Terraform needs that action to read the workspace list of an `anthropic_telemetry_destination`, meaning the list behind the resource's `workspaces` argument. Without the action, Terraform warns and does not see changes to the list, which matches both symptoms you describe.

Even with the action in place, Terraform on Claude Platform on AWS sees only the workspaces of your account and Region.